C# and Go developers who define agents for the Claude Managed Agents beta share most field spellings. Both use capitalized forms: `Name`, `Model`, `Effort`, `System`, `Tools`, `Skills`, `Multiagent`, `Description` and `Metadata`. They part ways on MCP servers, where Go has `MCPServers` and C# has `McpServers`. Java and PHP call that field `mcpServers`, and its base name is `mcp_servers`. In Ruby, the system prompt goes in `system_` rather than `system`.